You may want to keep a session volume's files before removing the volume to relieve a full Docker disk in self-hosted Claude Managed Agents on Docker Compose. Going through a container won't work in that condition. On Linux, read the files directly and store them on a different disk, using `docker volume inspect` to find the mountpoint and `tar` to make the copy:

```bash
(umask 077 && sudo tar \
  -C "$(docker volume inspect -f '{{.Mountpoint}}' <volume-name>)" \
  -cf - . > <file-on-another-disk>)
```